A law firm's knowledge director is preparing a memo for partners who want to know whether an AI vendor has checked its models on work that resembles theirs. She needs to say what was tested and who says so. On its Claude for legal teams page, Anthropic states that Claude is tested on three things: contract review, citation accuracy, and long-document comprehension. Anthropic adds that its models meet high legal benchmarks. In her memo she can attribute that statement to Anthropic. For a specific number, the same page carries a testimonial reporting that "Claude Opus 4.7 scored 90.9% on Harvey's BigLaw Bench, the highest of any Claude model." That score belongs to Claude Opus 4.7 on that one benchmark, so her memo names both.